User-role content in the transcript of a local Claude session (one running on a user's machine) includes more than the prompts a person entered. The Compliance API's local session messages endpoint, offered to Claude Enterprise organizations, shows skill content undistinguished from other user text whenever the client sent it as message content. The same role also holds project instruction files, which appear as ordinary user content; `CLAUDE.md` is one such file.